An archived workspace on Claude Platform still holds its files and message batch results, because archiving doesn't delete them. Those contents can no longer be downloaded or deleted afterward, and the archiving itself can't be reversed. A platform deleting the user profile of an Enterprise Frontier Safeguards (EFS) customer handles the data beforehand: it downloads the files and results that it needs, deletes those that it must erase, and only then archives the linked workspace.